People who use Anthropic's services can generally expect to be told if a government asks for their data. There are circumstances in which they will not hear about it: Anthropic may believe the law prohibits it from telling them, or a rare exception may apply, such as a child being at risk of harm or an emergency. The commitment to give notice, along with these limits, belongs to Anthropic's policy for handling governmental requests for user information.